**I've been browsing plugins and assumed Exa Deep Research is just a general web search box. A colleague wants to look up companies and find papers, so we'd need something else for that, right?**

Not according to its Claude marketplace listing. The listing for the Exa Deep Research plugin says it provides MCP (Model Context Protocol) tools and research skills "for comprehensive web search, people discovery, company research, academic papers, and more." Broad web search is the first use named, but company research and academic papers are both stated explicitly, along with people discovery. Your colleague's two tasks therefore fall within what the plugin is described as covering. The closing "and more" indicates that the four named areas are not presented as a complete list.